OCSF is the example of a common schema that Anthropic's Michael Moore gives for normalizing security log events, which he recommends doing when possible. His December 2026 article "Seven security projects for defenders to start now" adds further measures for making logs easy to understand and analyze: synchronize clocks and record events in UTC, use consistent identifiers for users, hosts and workloads, and document what each field means. His reason for the last is that an agent, like a new analyst, may draw the wrong conclusion from an undocumented field.